**Q: I'm reviewing a fork PR on Claude Code Action. Nothing is failing, and `claude-review.yml` plus the `test-*.yml` jobs are marked skipped. I'm reading that as a pass. Fair?**

No. A skipped job has not passed, and the contributing guide for anthropics/claude-code-action says so directly in its steps for maintainers. On pull requests from forks whose author lacks write access, jobs that call Claude show as skipped. The guide's examples are `claude-review.yml` and the jobs in the `test-*.yml` workflow files.

The `test-*.yml` jobs run on `main` after the merge, so their results arrive only then. What does run on an approved fork pull request is `ci.yml`, which covers the tests, the type check and the format check.